Farida, a developer at a news outlet, has finished the files for an add-on that the newsroom will use with Claude. She wants her release pipeline to publish it under the company's ownership, and she is unsure whether she must register an empty entry first and upload the files afterwards.

She does not need two steps. In the Claude Platform Organization API, Create Plugin creates an organization-owned Plugin and its first version together, by uploading the version's files:

```
POST /v1/organizations/plugins
```

After that request, the Plugin exists and holds version content from the start. When the pipeline needs to look the Plugin up again, Get Plugin retrieves it by ID, which goes in the path:

```
GET /v1/organizations/plugins/{plugin_id}
```